**Q: How does the Zoom plugin's Web example structure its command channel messages and route them on arrival?**

In Anthropic's knowledge-work-plugins repository, the Zoom Video SDK example wraps each command as `JSON.stringify({ type, data })` before sending. The receiver runs `JSON.parse` on `payload.text` inside a try/catch, logging the raw text as a fallback. A switch on `data.type` then dispatches, with a default case for unknown types.

```javascript
function sendCommand(cmdClient, type, data) {
    const message = JSON.stringify({ type, data });
    cmdClient.send(message);
}

client.on('command-channel-message', (payload) => {
    try {
        const data = JSON.parse(payload.text);
        handleCommand(data);
    } catch (e) {
        console.log('Raw command received:', payload.text);
    }
});

function handleCommand(data) {
    switch (data.type) {
        case 'ping':
            console.log('Received ping');
            break;
        case 'transfer':
            console.log('Transfer info:', data);
            break;
        default:
            console.log('Unknown command type:', data.type);
    }
}
```